To retire an old key, the developer of a garden-centre plant identifier edited the deployment file so the value was blank:

```bash
ANTHROPIC_API_KEY=""
```

The identity-based sign-in variables are all in place, yet the switch to short-lived Claude API tokens may still not happen.

In the Anthropic SDK's credential precedence chain, the ordered list of places it looks for credentials, `ANTHROPIC_API_KEY` and `ANTHROPIC_AUTH_TOKEN` rank above the Workload Identity Federation variables and override federation entirely. Both must be unset when migrating from API keys. Blanking is not a safe substitute, because a variable set to an empty string can still occupy its slot in the chain.

The line should be deleted from the deployment file, or the variables removed in the shell:

```bash
unset ANTHROPIC_API_KEY
unset ANTHROPIC_AUTH_TOKEN
```

Any other unused credential variable deserves the same treatment.